**Q: I run our gateway, and a header called `x-claude-code-managed-settings-checksum` started arriving from Claude Code clients. We changed nothing. Where did it come from?**

It came with a client update. Claude Code 2.1.327 (November 17, 2026) added `x-claude-code-managed-settings-checksum` to the gateway hint headers. The header is sent where managed settings set this variable:

```
CLAUDE_CODE_GATEWAY_HINT_HEADERS=1
```

That included deployments whose managed settings already had the variable set before the release. If your managed settings enabled hint headers earlier, no further opt-in was needed, which explains why the new header appeared without any change on your side.